**How the `models` block sets the default Opus on a Claude apps gateway**

The `models` block in `gateway.yaml` influences which Opus version Claude Code developers get after signing in to a Claude apps gateway. When it lists an Opus, they receive the newest one listed by its built-in ID, counting from Opus 4.7 on. Sonnet follows identical rules from Sonnet 4.6 on. Order matters: put newer versions first, because Claude Code can skip them otherwise. The block isn't the only factor, since a default model, a policy, or an upstream's `models` list can change the outcome as well.